A family-run brewery's brand book was approved by its founders four years ago and has never been replaced. The marketing coordinator fears that an age filter will throw it out before anyone reads it.

Under the discover-brand source ranking in Tribe AI's Brand Voice plugin for Claude Cowork, it stays in. Official, approved brand documentation belongs to the AUTHORITATIVE category, and AUTHORITATIVE sources have no hard recency cutoff. Official brand guides remain valid regardless of age unless they are explicitly superseded by a newer version. This differs from OPERATIONAL, CONVERSATIONAL and CONTEXTUAL material such as templates, call transcripts and industry reports, which is generally excluded from full retrieval once it is older than 12 months. Should the brewery publish a new edition that explicitly supersedes the book, the old one would lose that standing.